The Tunnel OAuth configuration, which stores OAuth URLs on a Claude Enterprise MCP tunnel connector, is turned on while an Owner adds the connector. In claude.ai, the Owner opens **Organization settings > Connectors**, clicks **Add** or **Add connector**, picks the custom connector option, and selects **Web** if asked for a type. Next come the connector URL (the MCP server's tunnel hostname plus its path), the name and the authentication settings. With OAuth as the **Sign-in method**, the setting is under **OAuth client**, inside **Advanced** if the dialog has it. The Owner then enters the values and any client ID.